`ResultError` is the exception that the Claude Agent SDK for Python raises when a run ends with a terminal error result. The Claude Cookbook's scheduled repository reviewer catches it and logs `exc.subtype`, `exc.terminal_reason` and the run's cost, which it reads from `exc.data`. A cost that isn't a number is logged as "n/a".

```python
except ResultError as exc:
    cost = (exc.data or {}).get("total_cost_usd")
    cost_str = f"{cost:.4f}" if isinstance(cost, (int, float)) else "n/a"
    print(
        f"REVIEW-CYCLE-INCOMPLETE stage=run-2 subtype={exc.subtype} "
        f"reason={exc.terminal_reason} cost_usd={cost_str}"
    )
    raise
```